A business school lecturer is preparing a class on whether software will stay a research aid for investors or come closer to the choice of what to buy. He wants a practitioner's prediction to put before students.

BlueFlame AI, which uses Claude to power analysis for small investment teams, offers one in Anthropic's BlueFlame case study. The company sees AI as key to leveling the playing field in investment analysis. CTO Ed Chu said, "As teams get more comfortable with the technology and it improves, we see AI playing a bigger role in the investment decision process itself." The statement is a forecast, not a description of what BlueFlame's platform already does, and it carries two conditions: teams growing more comfortable with the technology, and the technology improving.